`brk-multihub://pivot.claude.ai` is the redirect URI that the NAA (nested app authentication) broker uses when the Claude Office add-in signs in from desktop Office or Outlook on the web. If a customer's Entra app lacks it, sign-in fails with `AADSTS50011`. Its companion, `https://pivot.claude.ai/msal-redirect.html`, is the single-page application fallback for Excel, Word and PowerPoint on Office for the web, since those hosts don't inject the NAA bridge. The claude-for-msft-365-install plugin documents both.